A Claude subscriber who clicks "Cancel" partway through a billing period still has the paid plan for the rest of that period. This holds for both Pro and Max. Access lasts until the billing period ends, because that is the point at which the cancellation takes effect. Someone moving to a new Claude account can therefore keep using the old plan in the meantime.